**Returning to a backgrounded Claude Code session**

To pick up work that was launched with `claude --bg` or through agent view, look for entries marked `bg` among the interactive sessions. Claude Code has listed them together under `/resume` since version 2.1.144. A session brought back in 2.1.144 also holds on to its own model; previously it could inherit whatever a different session had selected with `/model`.